An order-processing agent for an online shop, built on the Claude API, should make its calls one at a time: reserve the stock, then charge the card. The developer saw both calls arrive in one response, so she added a setting to the follow-up request that carries the results. The two calls were still in the conversation, and she concluded the setting did nothing.

The setting is `disable_parallel_tool_use`, and the likely problem is timing. It has to be set on the request that returns `tool_use`, meaning the request whose response contains Claude's tool calls. Setting it on a later request has no effect on tool calls made earlier, which explains why it can seem ignored. In the shop agent, it belongs on the request that first asks Claude to process the order, before those calls are produced.